Conversations that work without streaming but break on the next turn once streaming is on may be losing a stream event. The event to keep is `signature_delta`, and building the message with the SDK's helper preserves it. Storage is the other place to check, since the whole signature of each thinking block has to be saved. Truncated, altered, and empty signatures all lead to the same Claude API 400 error: "messages.{i}.content.{j}: Invalid `signature` in `thinking` block".